Baremetrics, a plugin in the Claude marketplace, pairs a list tool with a get tool for three kinds of data. Subscriptions have `list_subscriptions` and `get_subscription`, plans have `list_plans` and `get_plan`, and charges have `list_charges` and `get_charge`. All six tools are read-only, in keeping with the plugin's read-only access to Baremetrics SaaS analytics.